**Beyond plain REST calls, does Zoom offer event streams, GraphQL or transcription? My server has no public endpoint.**

Zoom offers all three, as listed by the Zoom plugin's `build-zoom-rest-api-app` skill (anthropics/knowledge-work-plugins). Events arrive in two ways. Webhooks deliver real-time notifications for 100+ event types, and WebSockets provide persistent event streaming without public endpoints, which is the option that matches your server.

For flexible queries there is a GraphQL API with a single endpoint at `v3/graphql`; it is in beta. Transcription falls under AI Services / Scribe, which handles file and archive transcription through Build-platform endpoints that are authenticated with JWT (JSON Web Token).